Farid leads a small backend team and edits the project's Claude Code configuration by hand. One of his rules about which tools Claude may use does not seem to work, and he has been rereading the file character by character in search of a typo.

Claude Code gained two checks for this kind of mistake in August 2025. Version 1.0.82 (August 16, 2025) added validation that prevented invalid fields in `.claude/settings.json` files. Version 1.0.97 (August 29, 2025) made the `/doctor` command validate permission rule syntax and suggest corrections.

A permission rule is an entry such as `Bash(python:*)` that matches a tool use. Since Farid's problem is a suspect rule, he types the diagnostic command in a session and reviews the corrections it suggests:

```
/doctor
```